**I do brand protection and I'm new to Anthropic's `ip-legal` plugin. Can it only write outgoing letters, or does it help when a notice lands on my desk too?**

It works in both directions. The IP Counsel Plugin (`ip-legal`) in the claude-for-legal repository has a cease-desist skill that either drafts a cease-and-desist (C&D) letter or triages one you received. Before anything is sent, the skill routes the letter through your practice's approval matrix, which records who approves sending each letter type. DMCA work belongs to a separate skill called takedown. That skill covers three jobs: a DMCA notice you want to send, a response to a takedown you received, or a counter-notice. Whatever either skill produces is a draft for attorney review.